**I used to start Claude Science by typing `claude-science` in a terminal. What do I launch now?**

You open a chat in Claude. The `claude-science` command and the separate Claude Science app were the two ways into the old Claude Science desktop app, and that app has closed; access ended on December 16, 2026 (January 8, 2027 for Enterprise). The current Claude Science is part of Claude, and you open it in a chat on web, desktop, or mobile. It has to be turned on first, which you can check at claude.ai/science. Team and Enterprise users who can't add it should ask an Owner.